Freelance web developer Ingrid has just added the Better Stack plugin to Claude for a client project. She isn't sure whether Claude is actually linked to Better Stack yet, and she would like that confirmed before asking for anything bigger.

The plugin includes a skill for this first step, called connect-betterstack. As described in the Claude marketplace listing, it connects the Better Stack MCP server and checks that it works. The listing says to use it when the user installs the Better Stack plugin or asks to set it up. Ingrid fits both cases: she has just installed the plugin, and she can simply ask Claude to set up Better Stack. The skill covers both making the connection and verifying it.